# Troubleshooting: adding an SSH connection in Claude Desktop

Claude Desktop can run Claude Code on a remote machine over SSH. This entry covers two obstacles during setup.

## You can't find Add SSH connection

The command lives in the environment selector on the **Code** tab. Hover over the controls to find the one with the tooltip **Runs on** or **Environment**.

- **No selector is visible.** Open the folder menu, which is the first control under the prompt box, and go to its **Environments** submenu.
- **The selector opens, but the command is missing.** Open the **Other machines** submenu and select **Add SSH connection** there.

## The connection or session doesn't come up

A successful `ssh` login from your terminal is required, but it's only one of the conditions. If Desktop shows `Connection failed` after **Test connection**, or the session doesn't get going, confirm that the remote machine meets each of these requirements:

| Check | What must be true |
| - | - |
| SSH server | SFTP (file transfer over SSH) is enabled. |
| Account shell | The shell set for your account runs commands sent over SSH. |
| Free space | The home directory has about 1 GB available. |
| Mount options | The home directory's file system isn't mounted `noexec`. |
| Network | The machine has the network access that Claude Code requires. |

The space and mount checks exist because Desktop installs Claude Code and a helper program into `~/.claude/remote/` on the first connection. For the network check, a remote machine running Linux that needs a proxy or a CA certificate must have it set for SSH sessions.